A general counsel is sorting out tools for a department whose lawyers each have a specialty. One reviews supplier contracts, one supports acquisitions, one advises HR, and one handles data matters. She wants to know which package belongs to whom.

In Anthropic's Claude for Legal repository, four plugin directories line up with those roles. `commercial-legal` covers in-house commercial work: vendor, NDA and SaaS review, renewals and escalations. `corporate-legal` covers M&A diligence, closing checklists, board consents and entity compliance. `employment-legal` covers hire and termination review, worker classification, leave and investigations. `privacy-legal` covers DPAs (data processing agreements), DSARs (data subject access requests), PIAs (privacy impact assessments), privacy triage and policy monitoring.

Each lawyer installs the matching plugin and runs its cold-start interview first, for example `/commercial-legal:cold-start-interview`.